**We rebuild our system prompt every turn so it has the current cart contents. Will that keep working once we adopt message threads?**

Not within a single thread. A message thread (Messages API beta, header `message-threads-2026-08-12`) takes `system` and `tools`, plus any `cache_control` set on them, from the create request only. A continue request that includes either field, even as `null`, gets a 400.

Different values need a new thread: a request with `"thread": {"type": "create"}`, the full conversation from your own copy, and the new `system` or `tools`. On Claude Fable 5.2/5.1, Claude Mythos 5.2/5.1, Claude Opus 5.6/5.5, Claude Sonnet 5.6/5.5 and Claude Haiku 5.5, omit all `thinking` and `redacted_thinking` blocks from that conversation, or the create request can return a 400.